**If Box is listed in my `.mcp.json`, the employment-legal setup will mark it as connected, right?**

It is told not to. The cold-start-interview skill of the employment-legal plugin, in Anthropic's claude-for-legal repository, separates two ideas. A connector that appears in `.mcp.json` is only "available", while one that is actually responding is "connected". The skill warns that confusing the two "destroys trust". Where a test is possible, Claude is instructed to call a simple MCP tool, such as a list or a search, and to report ✓ only if that call returns successfully. The rule is stated flatly: "Never report ✓ based on configuration alone." A Box entry that sits in the config and cannot be tested gets the ⚪ "configured but not verified" mark.